**Q: Checking my understanding of Claude Code Action v1.0: if I leave `prompt` out, it only does something when someone mentions @claude. Have I got that right?**

Yes. Claude Code Action (anthropics/claude-code-action) v1.0 picks its mode automatically. With no `prompt` input and an @claude mention, it runs in interactive mode, in which it waits for and responds to @claude mentions and creates tracking comments that show its progress. If there is neither a `prompt` nor an @claude mention, no action is taken. A step for interactive use can look like this:

```yaml
- uses: anthropics/claude-code-action@v1
  with:
    anthropic_api_key: ${{ secrets.ANTHROPIC_API_KEY }}
```

Adding a `prompt` switches the action to automation mode, which executes immediately without waiting for a mention.